An invoicing agent for freelancers has a tool that emails bills to clients. Before condensing a long session, the developer worries that Claude will reread "send it to Dana" in the history and email the invoice a second time.

On-demand compaction, the beta Claude API feature behind the `compact-2026-09-04` header, rules that out. Its summarization call reads the tool definitions in the request, yet it never executes a tool. The call runs on the model, system prompt, tools and thinking settings given in that same request, so the email tool can and should stay listed.

Two related conditions apply. If the last `assistant` turn ends in a tool call, its tool results must be sent first or the API rejects the request. A `tool_choice` of type `any` or `tool` is rejected as well.